A publishing house built a service that inspects only file uploads to Claude and returns an error for anything else. It had an outage, the team fixed it, and checks still have not resumed an hour later.

The service is an AI security server for Inference hooks (Claude Enterprise only), and its outage tripped the circuit breaker, which halts enforcement after sustained webhook failures. Beginning 3 minutes after a trip, Anthropic probes for recovery at most about once per minute. The probe is the synthetic prompt that **Test connection** sends: signed like any request, free of user content, with `source.application` set to `config-test`.

Any valid verdict, allow or deny, resets the breaker and enforcement resumes. An error is a webhook failure, so the breaker stays tripped while the probes continue. Even a files-only server must answer that prompt normally, for example with HTTP 200 and `{"action": "allow"}`.